A graduate student who has just joined a drug discovery lab keeps hearing that a promising compound may still never become a medicine, and he wants to understand what kind of model addresses that question. The term he needs is ADMET, which stands for absorption, distribution, metabolism, excretion, and toxicity. Inductive Bio, a company with a plugin in the Claude marketplace, builds ADMET models. According to its listing, these models predict the chemical and pharmacokinetic properties that determine whether a molecule can become a viable drug. Such predictions bear directly on the student's question, because they concern the properties that decide viability. The listing names examples of ADMET assays that Inductive Bio's full suite covers, among them microsomal stability, CYP inhibition, and hERG inhibition.